**Q: So with no API key, scan-plugins does nothing at all?**

It still does one job. Besides the Claude-based review, the scan-plugins action in anthropics/claude-plugins-community includes a static pin check that is deterministic and needs no auth. The check is independent of the AI review and runs even when Anthropic auth is absent. It classifies every MCP server declared in each target's `.mcp.json` and under `mcpServers` in `plugin.json`, looking for servers launched through a package-manager runner with an unpinned, floating package spec. The classifier logic is in `lib/pin-check.sh`, and its golden vectors are in `test-pin-check.sh`. Without auth, only the AI review is skipped.